# Questions and answers: the legal-builder-hub `cold-start-interview` skill

**When is it meant to be used?**
This skill, part of the legal-builder-hub plugin in Anthropic's anthropics/claude-for-legal repository, is for a fresh install or for a user who says "get me started" or "what should I install". It also re-runs the integration-availability check after an MCP connector is added or removed. Two optional arguments appear in its hint, `--redo` and `--check-integrations`.

**How long is it?**
By its own account it is short, unlike the other cold-starts: five questions, then a recommendation. The skill sees itself as the onboarding recommendation engine for a plugin it calls "the app store".

**Does a connector change mean answering everything again?**
No. With `--check-integrations`, only the integration check from Part 0, the opening stage, is repeated. The `## Available integrations` table in the plugin's CLAUDE.md is updated, while the role and practice profile stay untouched.

**What happens to configuration saved at the old cache path?**
The old location is `~/.claude/plugins/cache/claude-for-legal/legal-builder-hub/*/CLAUDE.md`. When a populated file, free of `[PLACEHOLDER]` markers, exists there and not at `~/.claude/plugins/config/claude-for-legal/legal-builder-hub/CLAUDE.md`, Claude is instructed to copy it to the config path and tell the user what was migrated.

**Which questions should not be repeated across legal plugins?**
Those whose answers belong in the shared company profile, provided that profile exists: practice setting, company name, industry, what the company sells, size, jurisdictions, regulators, risk appetite and escalation names. Matters such as playbook positions, review framework, house style and supervision model remain per-plugin.